An office coordinator was asked by colleagues whether the newer spoken features in Claude would work for everyone, given that some staff use phones, some use the desktop and others stay in a browser. The answer covers all three groups. Anthropic released the July 23, 2026 update to Claude's voice mode in beta for all chat users on mobile, desktop and web. That update brought Claude Opus and Claude Sonnet to voice mode alongside Claude Haiku, access to connected tools such as Gmail and Slack, and many more languages. When she passes this on, two details belong in her note. The release is labeled a beta, and what each person gets depends on the plan: Free includes Claude Haiku and one connected tool, and paid plans add the other models and all connected tools.